CLAUDE.md in anthropics/anthropic-sdk-csharp sets three exception rules for new code in the Anthropic C# SDK. New code reuses the existing exception types rather than adding types or throwing BCL (.NET base class library) exceptions for SDK conditions. It keeps the original exception as `InnerException`. It also leaves HTTP-status mapping to `AnthropicExceptionFactory`, the component that picks the concrete exception subclass for a status.